Submitting a skill to your organization's library in Claude doesn't lock you out of it. On Team and Enterprise plans where review is required, your copy remains usable and editable while the reviewer considers it, and you are free to withdraw the request. Approval is announced by email. If the reviewer wants something different, their note appears on the skill with the label changes requested, one of three review statuses along with pending and published.